**We're not on Claude Enterprise. Can we still script Claude Tag?**

*Small company, and I'd love to automate our Claude Tag setup. A colleague told me that sending the beta header is all it takes to get in. True?*

Your colleague has half of it. The Claude Tag API is in beta and its beta header is `experimental-claude-tag-2026-10-21`, but the header does not decide who is eligible. The API is available to Claude Enterprise organizations only, so an organization that isn't on Claude Enterprise can't use it. If your company does become a Claude Enterprise organization, your scripts or Terraform configuration can call the Claude Tag API with that exact header value, and you should plan around the fact that it is still a beta.